**Disable, delete, or replace the secret: which request fits?**

Three Admin API requests change how an existing organization webhook endpoint (beta, Claude API) receives events, and they solve different problems.

| Goal | Request | What to expect |
| --- | --- | --- |
| Stop deliveries and keep the endpoint | `POST /v1/organizations/webhooks/{webhook_endpoint_id}` with `"state": "disabled"` | Events during the disabled period are skipped for good |
| Stop deliveries and remove the endpoint | `DELETE /v1/organizations/webhooks/{webhook_endpoint_id}` | The endpoint is deleted |
| Retire the current signing secret | `POST /v1/organizations/webhooks/{webhook_endpoint_id}/regenerate_signing_secret` | The old secret stops working immediately |

**Disable when you plan to return.** An update with `"state": "enabled"` restarts deliveries, whether you or Anthropic turned the endpoint off. Nothing is replayed, so catch up on missed events once it is back. A disabled endpoint still counts toward the organization's limit of 32.

**Replace the secret when the receiver is ready.** The signing secret is what your receiver uses to verify signatures. No grace period exists: later deliveries, and retries of earlier events too, carry signatures made with the new secret. Load it into the receiver right away.

The remaining three requests help before and after. `GET /v1/organizations/webhooks` lists endpoints, `GET /v1/organizations/webhooks/{webhook_endpoint_id}` reads one, and `POST /v1/organizations/webhooks` creates one. Every request of the six needs `anthropic-beta: webhooks-2026-10-07`, a header that the SDK and the CLI supply on your behalf.